# Git in a shared worktree: the Claude Code Migration Kit's reasoning

In the Claude Code Migration Kit, a starter kit for large-scale language migrations with Claude Code, many agents can work in the same git worktree at once. A worktree is a single checked-out set of files, so a command that changes it affects everyone using it. The kit's `settings.json` therefore carries deny rules, which are permission rules that block commands, against mutating git commands.

The kit makes its case with arithmetic. When sixteen agents share a worktree and one of them runs `git reset`, the other fifteen lose their in-flight work. `git checkout` has the same effect. Commands that only read the repository are treated differently: `git status`, `git diff` and `git log` remain available, since reviewers rely on them as evidence.

One command is singled out. `git clean` is denied "with special prejudice," because the translated outputs exist only as untracked files until the batch commit. For a fan-out, the stage in which work is spread over parallel agents, the kit ranks it as the single most destructive command.

Commits still get made, but the loop agents do not make them. The orchestrating session commits, and it does so at batch boundaries.

This protection has a stated limit. Deny rules work by pattern matching, and a determined wrapper script can get around the patterns. The kit describes the rules as guardrails against accidental invocation inside loops and says plainly that they are not a security boundary.